Suppose the task given to a writer agent asks for its answer inline, while the grader's criteria inspect a file at `/mnt/session/outputs/`. In the Outcomes feature of the Claude Managed Agents beta, a contradiction like this does not make the grade-and-revise loop thrash; the loop comes back with the result `failed`. To avoid it, make the `description` (the writer's task) and the `rubric` (the grader's criteria) in `user.define_outcome` match on the artifact's location and format.